**Device settings that hold alongside the claude.ai admin console**

An organization can have managed settings in the claude.ai admin console while a device also carries its own Claude Code managed settings, delivered as `managed-settings.json` or as the equivalent MDM or HKLM policy. On 2026-10-29, Claude Desktop v4.4212.0 made certain device-level values take effect even in that situation. The values covered were `remoteControlAtStartup: false`, `browserExternalPageTools` and `disableBrowserExternalNavigation`.